**The MCP Authorization Interest Group: purpose and limits**

Authorization work on the Model Context Protocol (MCP) has one chartered home, the Authorization Interest Group, or Auth IG. By type it is an Interest Group. Three kinds of participants meet there: people who implement MCP, vendors of identity providers (IdPs), and security practitioners.

The group's job has three parts. It brings real-world authorization problems to light. It judges whether each problem deserves a solution and whether that solution belongs in MCP. And it gives authors a dependable audience from across authorization topics, to whom they can show SEPs (proposals that go through MCP's SEP process), drafts for the ext-auth extensions, prototypes, and deployment results.

Extension interoperability reports are a good illustration of that last part. The ext-auth extensions live at github.com/modelcontextprotocol/ext-auth, and such a report describes what happened when independently built implementations were paired end to end. One example is running an IdP, a client, and an authorization server together through the Enterprise-Managed Authorization ID-JAG exchange. The report covers capability gaps found in the IdP, the workarounds used, and input for conformance scenarios.

The group's structure is compact. Conversation and rough consensus take place in a single channel, `#auth-ig`, and on a single recurring call. What comes out of the group is drafts and demos, not additional standing groups.

Its authority is limited as well. The Auth IG can comment on a proposal and indicate that it supports it, but it cannot accept a SEP or an extension. Sponsorship of a SEP is governed by the SEP guidelines, and the decision to accept rests with Maintainers and Core Maintainers.